Under the title "Preserved thinking," Claude Platform documents why a request can be rejected with a 400 error when it sends thinking blocks back after earlier turns of the conversation were edited. Thinking blocks are the parts of a response that carry the model's reasoning. The topic is listed as a reference for Claude Sonnet 5.6 (`claude-sonnet-5-6`), where adaptive thinking is always on. The warning covers two actions taken together, returning the thinking blocks and changing prior turns, and it says that the error can occur. The explanation is at https://platform.claude.com/docs/en/build-with-claude/preserved-thinking.